# Worked Example: Choosing a Schedule for the On-Call Kit Weather Report

A team using Anthropic's On-Call Kit (anthropics/oncall-kit on GitHub) is filling in the weather report routine from `templates/routines.md`. This routine asks Claude to run the repository's weather skill, a markdown instruction file, on a repeating schedule. Three timing placeholders need values:

| Placeholder | Template value |
|---|---|
| Schedule interval | 10 min |
| Target gap while a page-severity incident is open | 10 min |
| Target gap when quiet | 60 min |

The schedule interval controls how often the routine fires. The two target gaps belong to Phase 0 of the weather skill, the cadence guard, which decides whether a given firing does anything. Because of that guard, most firings exit after two reads.

**First attempt.** The team keeps both target gaps but sets the schedule to every 30 minutes. During a page-severity incident the guard aims for a 10-minute gap, yet the skill is only started every half hour. The guard can skip firings but has no firing to act on in between, so the incident cannot get its tight cadence. The template warns against exactly this: never set the schedule slower than the fastest target gap.

**Second attempt.** The team sets the schedule to every 10 minutes, the template's own placeholder value, which matches the fastest target gap. An open page-severity incident can now be covered at a 10-minute gap. When things are quiet, the schedule still fires every 10 minutes, and the guard, working toward its 60-minute gap, lets most of those firings exit early.

The rule the kit gives is that the schedule interval is the tightest cadence the team ever wants, and slowing down is left to the guard inside the skill.